# Screen reader mode in the Claude Code CLI

Claude Code's command-line interface has a screen reader mode that returns the program to a basic terminal experience. Output arrives as plain, sequential text, without visual embellishments, and Claude Code adds labels and cues to that text.

The mode was built with screen reader users and for them. Its audience is wider than that group, however. Anyone who wants plain output can benefit, including people reading on a braille display, people working over a slow connection, and people who keep transcripts of their sessions.

Labels carry much of the structure. Four prefixes identify what kind of content follows:

| Prefix | What it introduces |
|---|---|
| `you:` | A message written by the user |
| `claude:` | A reply from Claude |
| `tool:` | Tool activity |
| `Permission Required:` | A permission prompt |

Because the prefixes are searchable, the terminal's own search feature doubles as a way to navigate. Searching for `you:` moves between the user's own prompts, and searching for `Permission Required:` finds the permission prompts in the conversation.

Screen reader mode needs Claude Code version 2.1.181 or later. On a supported version there are three ways to switch it on: a command-line flag (`--ax-screen-reader`), an environment variable (`CLAUDE_AX_SCREEN_READER=1`), or an entry in the Claude Code settings file (`"axScreenReader": true`).